Opting in once does not turn on live text previews for the rest of a Claude Managed Agents (beta) session. Each newly opened stream decides for itself, so a second connection, or one reopened later, that leaves the opt-in off will see complete buffered events and never an `event_start` or `event_delta`. The Python SDK stream below has not opted in:

```python
with client.beta.sessions.events.stream(session.id) as stream:
    for event in stream:
        print(event.type)
```

What it lacks is the per-connection `event_deltas[]` query parameter, written `event_deltas` in Python.